**If I ask Claude for a workout through athletedata, how does it get onto my watch?**

Claude sends it there directly. The athletedata listing in the Claude marketplace says that when you ask for a single session or a full training plan, Claude builds structured workouts in your own zones and sends them straight to your watch, ready to start with one tap. The watches named for this delivery are Garmin, COROS, Suunto and Apple Watch. That is a shorter list than the apps athletedata connects overall, which also includes names such as Polar and WHOOP.